**What describes a stored text document**

A text document saved at `/preferences/formatting.md` in a memory store comes back from the Claude API's beta List Memories endpoint with its location in `path` and its text in `content` (`null` under `view=basic`). Three identifiers accompany it: `id`, such as `mem_011CZkZ9X2dpNyB6YbtxvB6e`, `memory_store_id`, and `memory_version_id`, such as `memver_011CZkZBJq5dWxk9fVLNcPht`. The `content_sha256` and `content_size_bytes` fields describe the text, while `created_at` and `updated_at` are timestamps. Such a document is called a memory; its `type` is `"memory"` and its object name is `BetaManagedAgentsMemory`.